After swapping its backup model, a bike-shop repair advisor built on `claude-fable-5-1` stopped getting cheaper retries following refusals. The conversation is resent exactly as before, so the developer suspects the new model.

Fallback credit, in beta on the Claude API, confirms or clears that suspicion. With `fallback-credit-2026-07-01`, the `usage.fallback_credit` object carries a `reason` when the refusal's token didn't redeem, and two reasons point at the fallback model. `invalid_target_model` says the chosen model isn't a permitted fallback model for this refusal, and the remedy is switching to a permitted one. `variant_fields_present` says the model doesn't accept some of the request's settings, and the remedy is removing the fields named in `remove_to_redeem`. Either correction can still redeem the token, provided the new retry goes out within 5 minutes of the refusal.